Kenji builds a dashboard for a university department that shows, for every Slack channel where Claude is set up, which settings are actually in force. His second page of results fails after he toggles an option mid-run, and once the whole request returned a 503.

Both outcomes follow from `include_inherited` on the Claude Tag List Slack Channels endpoint, which is in beta:

```
GET /v1/organizations/claude_tag/slack_channels?include_inherited=true
```

With `include_inherited=true`, each channel's `settings` holds what applies in that channel. If one of the settings levels needed to work that out could not be read, the request fails with 503 rather than resolving against it. As for paging, a `page` cursor resumes only a request made with the same `include_inherited` value. Kenji should fix that choice at the start of a run and keep it identical on every page he fetches.